Rashid manages developer tooling for a team whose C# services call Claude through Vertex AI. Sign-in is handled by a pile of scripts: one for the build pipeline, one for engineers at their laptops, and one that swaps settings when someone moves between projects. He would like the SDK to offer more ways to authenticate so the scripts can shrink.

Version 0.4.0 of the Anthropic C# SDK's Anthropic.Vertex package, released on 2026-05-05, added three authentication features to the client: Workload Identity Federation, interactive OAuth, and auth profiles. Rashid's first step is to check which release his services reference. Anything at 0.3.0 or earlier predates these additions and needs an update before he can evaluate them as replacements for his scripts.